A monitoring service that you can reach only by IP address isn't ready to receive traces from the Claude API, because the address you give Claude must use a hostname. Check three more properties of the service before setup: it is served over HTTPS, it listens on port 443, and it accepts protobuf-encoded data. Have credentials ready as well, for example an API key. A service with these properties supplies the OTLP/HTTP endpoint that a Claude OpenTelemetry destination, the setting that directs spans to your observability platform, requires.